**Why none of a bootstrap response applies yet**

A single value awaiting approval holds back an entire configuration response in Claude Desktop, including keys that need no consent of their own. On devices that prompt for consent, this happens the first time a bootstrap server sends a consent-gated value, such as `inferenceCredentialHelper`. The user releases the full response by choosing **Allow** in the window titled **Apply settings from your organization?**, which shows every pending value. Dismissing it doesn't skip the step: Esc, closing the window, and the **Quit** button all exit the app, and the question returns at the next launch.